**We're a GitLab shop, and I'd heard Claude's pipeline and review tooling only exists for GitHub. Are we out of luck?**

There is an option for you: a self-hosted Claude integration for GitLab CI/CD, made for GitLab pipelines.

The impression probably comes from Code Review for Claude Code, the Team and Enterprise feature that analyzes GitHub pull requests and comments inline on the issues it finds. Code Review covers github.com, self-hosted GitHub Enterprise Server, and GitHub Enterprise Cloud with data residency. For a team whose pipelines run on GitLab, the GitLab CI/CD integration is the way to bring Claude into them. Keep in mind that this integration is self-hosted.